**Both sides under 1,568 px, and Claude still resizes**

Short sides do not guarantee that a standard-tier Claude model leaves an image untouched. An 1100×1100 picture needs 40 × 40 = 1,600 patches of 28×28 pixels, more than the 1,568 permitted, so it gets resized. A 1075×1520 scan (A4 at 130 DPI) needs 2,145 and is processed at 924×1307. Developers who check only side lengths miss these resizes, which is the leading reason returned coordinates fail to line up. The trigger in both cases is the visual token limit.